**Flask manual dispatch on `Mcp-Method`**

Manual dispatch is how SEP-2243, the Model Context Protocol proposal created 2026-02-04, illustrates header-based routing in Flask (Python). One POST handler at `/mcp` reads the `Mcp-Method` header and branches on its value:

```python
@app.route('/mcp', methods=['POST'])
def mcp_handler():
    method = request.headers.get('Mcp-Method')
    if method == 'tools/call':
        return handle_tools_call(request)
    elif method == 'resources/read':
        return handle_resources_read(request)
    # ... etc
```

The extra code is needed because Flask strongly favors path-based routing. SEP-2243 covers Streamable HTTP and is Final, with the current MCP specification authoritative.